**Keeping Claude Tag on the newest model of a family**

A Claude Tag user who wants a thread, a channel's default or their own DM to stay on the newest Opus model can pick a whole family of models. Such a selection tracks whichever model in the family is most recent. Claude Code 2.1.284, dated September 28, 2026, introduced these model family choices, with labels such as "Opus (latest)".